AI Fluency for Small Business is a course that costs nothing and is offered on demand. The Claude changelog listed it as available alongside Claude for Small Business, Anthropic's package of connectors and ready-to-run workflows for tools such as Intuit QuickBooks, PayPal, and Google Workspace.